Seven models separate the longer Microsoft Foundry list for mid-conversation system messages from the shorter one: Claude Opus 5.6, Claude Fable 5.2, Claude Fable 5.1, Claude Fable 5, Claude Mythos 5.2, Claude Mythos 5.1 and Claude Mythos 5. The feature lets a Messages API request carry a `role: "system"` entry inside `messages`. Those seven appear only in the 13-model list, which belongs to Microsoft Foundry (hosted on Anthropic). The six-model list without them is the one for Microsoft Foundry (hosted on Azure).